**Q: Before I file a bug with Anthropic about a Claude API failure, is a timestamp plus my prompt text what I should attach? (Python SDK)**

Add the request ID to that report. The Claude API's HTTP reply carries a `request-id` header, and the Anthropic Python SDK copies its value into the `_request_id` property of every response object, so no header parsing is needed:

```python
message = client.messages.create(
    model="claude-opus-5-6",
    max_tokens=1024,
    messages=[{"role": "user", "content": "Hello"}],
)
print(message._request_id)
```

Log that value alongside your calls so that it is already recorded when you need to report a failure. The underscore at the start of the name can be ignored, because `_request_id` is a public property.